**Q: I set one organization default model in Claude Enterprise, yet a new conversation in one Claude product started on a different model than in another. Bug?**

It can be expected behavior. A single organization default may resolve to different models depending on the surface, meaning the place where members use Claude, such as Claude chat, Claude Cowork or Claude Code. When the model you chose isn't available in a product, that product falls back to Anthropic's recommendation. A few other settings are worth checking too: Claude Code's managed settings can pin its default model, a custom role can carry its own default that overrides the organization's, and a member's own model switch carries into their next conversation until you change the organization default.